# Worked example: one afternoon in Claude Desktop v1.18286.0

Priya, a developer, worked in Claude Desktop just after v1.18286.0 shipped on 2026-07-02. Each problem she met had a control added in that release or shortly before it.

She began a Code tab session on a very large repository and noticed that she had picked the wrong project. The app was showing step-by-step progress while it set up the session's worktree, the separate checkout that the session works in. She pressed Stop to cancel the checkout. The progress display and the button both dated from v1.17377.1 (2026-06-30).

Next she opened an older session whose working folder no longer existed. She used "Choose folder", new in v1.18286.0, and selected the project's current location. The conversation forked into that folder and the stuck session was archived. A session link then led to the "session not found" page, where "Switch organization" reopened it under the right organization.

While Claude was busy, Priya queued three messages and dragged the most urgent one to the top. One message included a screenshot, and Steer worked for it. Drag-to-reorder and Steer support for messages with images were both v1.18286.0 additions.

To run a recurring check on her own timetable, she scheduled a local routine with a custom cron expression, a text pattern that specifies run times. The Code tab had supported this since v1.15962.0 (2026-06-25).

Finally she switched to Cowork. Before Claude ran a dynamic workflow, a prompt explained what workflows do. That prompt, also from v1.15962.0, was shown one time only.